After a scan confirmed several vulnerabilities in his startup's API, Rafael, the company's only backend developer, needs fixes he can ship and some check that those fixes hold up.

Suggest Patches, an option of the Claude Security plugin for Claude Code (in beta), turns confirmed findings into patches. An adversarial panel reviews each patch. The output is a `.patch` file, and Claude can apply that file and open a pull request with it.

Rafael runs `/claude-security` in Claude Code and chooses Suggest Patches. Once the `.patch` file exists, he can have Claude apply it and open the pull request, which he then handles like any other change to his API.